The inbox of a photo-backup app fills with messages, and a keyword list does a poor job of sorting them. The developer wants one label per message and has measured the Claude call as too slow at `low` effort.

A Messages API request with thinking off returns the label with no reasoning first. In the Python SDK with Claude Haiku 5.5:

```python
client = anthropic.Anthropic()

prompt = (
    "Classify this support ticket as billing, bug, or feature "
    "request. Reply with the label only: Uploads stop at 90 percent."
)

response = client.messages.create(
    model="claude-haiku-5-5",
    max_tokens=1024,
    thinking={"type": "disabled"},
    messages=[{"role": "user", "content": prompt}],
)

for block in response.content:
    if block.type == "text":
        print(block.text)
```

The loop reads `block.text` from text blocks only. Moving to Claude Sonnet 5.5 takes two edits: `model="claude-sonnet-5-5"` and `thinking={"type": "between_tools"}`. Both models allow thinking off only at `high` effort or lower.